**Q: My struggling readers always get stuck on the toughest part of a standard, and honestly I'm tempted to cut it for them. How does Anthropic's differentiation skill handle that in social studies?**

It keeps the tough part in. Rule R2, standard scope preservation, in the social studies reference of the `k12-lesson-differentiation` skill requires every level to address the original standard. Every element of that standard stays in play across all levels, hard cases included. The reasoning given is that the standard's hardest cognitive demand is exactly what below-level students most need to encounter with scaffolds, so it is not the element to drop. Claude is therefore directed to add support around the demanding part for below-level students rather than remove it.